Last week Chiara, a technical writer fixing a docs site, accepted a plugin that Claude offered during a Claude Code cloud session. She assumed it would vanish when the job finished, yet it is still on.

That persistence is by design. When Claude suggests plugins in a cloud session, it shows a card with an **Add** button. Selecting **Add** turns the plugin on for the whole claude.ai account, and it stays on after the session ends.

Undoing the choice takes three steps. Chiara goes back to the card in the conversation and opens the plugin she added. She then selects **Manage**, which takes her to the plugin's page on claude.ai. Finally, she removes the plugin from that page. Had she wanted to skip it originally, ignoring the card would have been fine, since Claude carries on either way.